Each month a cycling advocacy group asks its agent to review bike-lane plans from eight neighboring towns and write one summary. The volunteer developer is about to build a job queue that starts a session per town and stitches the outputs together.

That orchestration code is unnecessary with a multiagent session in Claude Managed Agents (beta). The smallest useful setup is a `multiagent` block whose roster, the list of agents available for delegation, has one entry: `{"type": "self"}`. The agent becomes a coordinator that can hand self-contained sub-tasks, such as one town each, to copies of itself and combine what they report. The client still creates one session and reads one stream. With the Python SDK, this argument goes to `client.beta.agents.create`:

```python
multiagent={"type": "multiagent_20261001",
            "subagents": {"type": "enabled", "predefined_agents": [{"type": "self"}]},
            "workflows": {"type": "enabled"}},
```

Because workflows stay on, the `system` prompt also says when to start a workflow run.